Does a person need to look when an attestation with no stored activity disappears from the Compliance API's Security posture response for two consecutive runs? Yes, unless one of three things is true: both runs show `descriptive`, you hold a newer stored activity for the control that accounts for it, or an unresolved row 10 mismatch on the same control accounts for it. In the daily check, this is the review rule for resolving a row 10 placeholder, the record that stood in for the missing activity.